Promptable offerings, meaning products whose end users send open-ended prompts and get open-ended output, face an extra limit under Enterprise Frontier Safeguards (EFS) for customer traffic (beta). Among the companies that Anthropic has approved to offer EFS, only some can offer it for such a product. If yours is promptable and you don't know whether your company qualifies, check with Anthropic before you start the setup. Contact your Anthropic account team, or the Anthropic sales team if you have no account team.